Before matters can be triaged, Anthropic's `litigation-legal` plugin (claude-for-legal repository) needs a house practice profile recording risk calibration, dispute landscape and house style, and the skill that writes it is `cold-start-interview`. A separate recurring job is asking outside counsel for updates on every matter each week. Those portfolio-wide status-request emails are drafted in markdown, and also as Gmail drafts when a separately configured Gmail MCP server is authenticated, by the skill named `oc-status`.